Several identifiers are open in Dmitri's terminal: one for his organization, one for a workspace, some for individual messages, and one that starts with `rvc_`. He is a backend engineer at a news publisher, and he is writing a request that reports his team's decision on messages Anthropic flagged. He isn't sure which value belongs in the URL.

The one starting with `rvc_` is correct. Respond to Review Case, a beta endpoint of the Claude API, takes a single path parameter, `case_id`. It is a string holding the ID of the compliance review case, which is the record of flagged messages sent to the organization, and it has the form `rvc_...`:

```
POST /v1/compliance/review/cases/{case_id}/respond
```

Message identifiers go elsewhere. A message's `item_id` belongs in the optional `verdicts` array of the body. Dmitri should check the case ID before sending, because the response closes that case permanently.